# Self-check: knowing when a step of an MCP tunnel CA replacement is finished

These exercises concern Claude Enterprise MCP tunnels. A certificate authority (CA) signs the server certificate that the tunnel's proxy serves, and an Owner (Owner or Primary Owner in claude.ai) manages CAs under **Certificates** on the tunnel's page.

**Exercise 1.** You supplied the server certificate on Docker Compose and copied files from the new CA to a host at 14:10. The output of `docker compose logs --since 1h mcp-proxy` shows `TLS certificate reloaded` at 13:55 only. May you continue?

*Answer.* Not yet. The line must carry a time after the copy. The host also qualifies if you created its containers again after 14:10. Every host must satisfy one of those two conditions.

**Exercise 2.** You supplied a CA and its key. Each install now serves a certificate from the new CA, and an Owner offers to revoke the old one straight away. What comes first?

*Answer.* The tool-call test of the tunnel. When it passes, the Owner revokes the CA that has the old fingerprint. Requests fail immediately on an install that still uses a revoked CA.

**Exercise 3.** In the same supplied-CA replacement, on Helm, the old CA is revoked. A cluster holds `mcp-tunnel`, `ca-old` (the name you recorded), `ca-retry` (which `certificates.caSecret` names) and `ca-first-try` (unused, left by a repeated step). Which Secrets go?

*Answer.* Delete `ca-old` and `ca-first-try`. Both `mcp-tunnel` and `ca-retry` stay, the second because the chart value points to it. Repeat the cleanup in each cluster, and the replacement is complete.